Sharing a verified "over 18" attribute can confirm a Claude user's age when Anthropic asks for verification, as an alternative to facial age estimation or uploading a photo of an ID. The options on offer may vary, and this one is for people who already have the app that the attribute comes from, which is Yoti's Digital ID app.